**From a video of any scene to a booking answer**

A video of any scene, an essay, a piece of code: customers who can get Claude to produce almost anything along these lines face no real boundary on results. Customers who only ever receive what the product permits, like answers about their own bookings or listings from the developer's catalog, do face one. When a Claude Platform offering is classified as promptable or non-promptable, the former counts as open-ended output and the latter as limited output.